**Q: Do I really need to check the token audience on my MCP server? And if so, against what? Right now I compare `aud` to the exact string the user entered in Claude, and some sign-ins fail.**

Yes, the MCP authorization spec requires your server to verify that each access token was issued for it. The byte-for-byte comparison is a likely cause of the failures. Claude sends a `resource` parameter set to the canonical MCP server URL: path included, lowercase scheme and host, no trailing slash, fragment, or default port. Your authorization server should issue tokens with that audience, and your MCP server should accept the canonical value when checking `aud`. Another audience-binding mechanism that your token format supports is also acceptable, as long as it confirms the token was minted for your server and not another service.